Autonomous background work has its own measure in Claude's enterprise usage data, and that measure exists only for Claude Cowork. An administrator on the Enterprise plan who wants to see how much of this work each user has on each day can retrieve it from the Claude Enterprise Analytics API, where the metric is called dispatch turns.